Amazon Bedrock (bedrock-runtime), Claude Models on Google Cloud (Google managed), and Microsoft Foundry (hosted on Anthropic) have identical availability for preserved thinking, the feature that determines which thinking blocks from earlier turns Claude can use. Each offers it through the Messages API for all nine supported models: Claude Fable 5.2, Mythos 5.2, Fable 5.1, Mythos 5.1, Opus 5.6, Opus 5.5, Sonnet 5.6, Sonnet 5.5, and Haiku 5.5.